**Controlling reasoning cost when Claude's thinking cannot be disabled**

Switching thinking off is not possible on every Claude model; some offer no way to disable it. A developer trying to reduce reasoning spend on one of these models has to scale the amount of thinking down instead of removing it. The Claude API setting that does this, and the primary control over reasoning cost in that situation, is `effort`, which scales the thinking and tool-use tokens that the model spends.